**Worked example: four events after enabling the connector restriction**

A company on Claude Enterprise has verified its email domain and turned on "Restrict verified-domain connectors to your enterprise", which blocks Claude accounts outside the organization from connecting supported services with an address on that domain. Four things happen in the following week.

**Event 1.** Priya opens her personal Claude account and tries to connect her work Notion account. Sign-in fails, and she reads: "This corporate identity belongs to an Enterprise that manages access through their own Claude account. Sign in to your organization's Claude account to use this connection." Priya is the only one who sees it, because the setting sends admins no notification.

**Event 2.** Marco, signed in to his Enterprise Claude account, connects his personal Gmail. The connection succeeds. The setting doesn't restrict that direction, so Enterprise members can still attach services for personal use.

**Event 3.** Dana connected her work Google Drive to a personal Claude account two months before the change. That connection is still in place. The restriction evaluates new attempts only and leaves earlier connections connected.

**Event 4.** A manager asks whether the company can now consider deliberate data movement handled. The admin says no. The setting is a safeguard against linking a work account to the wrong Claude account by accident, and it doesn't take the place of data loss prevention.

Of the three connections, only Priya's was stopped, since hers was the one new attempt that paired a verified-domain identity with an outside Claude account.